**Claude C# SDK, structured outputs, raw schema. Request succeeded. Where's the JSON?**

It's inside the response's text content block, as a string that you parse. Structured outputs make Claude's response follow the JSON schema you sent through `JsonOutputFormat`, and the result of `client.Messages.Create` carries it in `response.Content`. Unwrap each block with `block.Value`, filter to `TextBlock`, and take the first match. Deserializing its `Text` with `JsonSerializer.Deserialize<JsonElement>` gives you a `JsonElement`:

```csharp
if (response.Content.Select(block => block.Value).OfType<TextBlock>().FirstOrDefault() is { } textBlock)
{
    var contact = JsonSerializer.Deserialize<JsonElement>(textBlock.Text);
    Console.WriteLine(contact);
}
```

For a contact-extraction schema with the properties `name`, `email`, `plan_interest` and `demo_requested`, the printed output looks like this:

```json
{"name":"John Smith","email":"john@example.com","plan_interest":"Enterprise","demo_requested":true}
```